Abency, a marketing-agency plugin in the Claude marketplace, lets users create and schedule social media posts from Claude. Five networks are named in its listing: Facebook, Instagram, LinkedIn, TikTok and YouTube. The plugin's list of tools includes three whose names concern posts, `create_post`, `delete_post` and `get_post_status`. Users make their requests in natural language, with no dashboard involved.